A note saying that the default margin rule applies while another customer has a different rule helps an estimator, but it exposes pricing policy and must stay out of the customer quote. Internal detail has its own document. That document records the buildup and its sources, comparable prior jobs, the margin line, the figures block, and per-operation hours with rung, path, cutting data basis, setup and run, range, variance and drivers. Rate values are matched to `MFG_LABOR_RATE`, a plant profile entry confirmed by a named person on a date, or a plant profile placeholder. It is the internal cost sheet of quote-build, in Anthropic's Claude for Manufacturing plugin.